**Getting a PDF out of Claude**

An application that must hand users a brochure or a report as a PDF can have Claude generate that file through the Claude API. Anthropic covers this case with one of its four pre-built Agent Skills, the ready-made extensions that give Claude expertise in a particular kind of task. PowerPoint, Excel and Word files have their own Skills, and PDF generation belongs to the one identified as `pdf`.